**Keeping personal data out of what Claude writes**

Reducing how much personal data shows up in Claude's responses is one aim of the safeguards Anthropic provides when Claude Free, Pro or Max users, including Claude Code users on those accounts, let their data be used to improve Claude. The stated effect is to help minimize personal data in outputs. The work behind it is Anthropic's research in post-training techniques.